A call center team leader hears her staff worry that AI will take their jobs, and she wants to know how the people building these tools see the human role. John Wang, co-founder of Assembled, whose Assist product relies on Claude, addressed this in Anthropic's case study. "Even the leading AI companies still use human agents for their own support," he said. "The key insight isn't replacing humans, but transforming how they work." Wang named three things Assembled is focused on identifying: which tasks AI should handle, how to escalate effectively, and where human expertise adds the most value. The case study says that instead of replacing human agents, Assembled Assist coordinates AI and human efforts.